`client.Beta.Environments.New` in the Anthropic Go SDK creates an environment for Claude Managed Agents. It takes a context and `anthropic.BetaEnvironmentNewParams`, which carries a `Name` and a `Config`. Setting the config union's `OfCloud` variant makes it a cloud environment. The call returns the environment and an error, and `environment.ID` looks like `env_...`.

```go
environment, err := client.Beta.Environments.New(ctx, anthropic.BetaEnvironmentNewParams{
    Name: "my-dev-env",
    Config: anthropic.BetaEnvironmentNewParamsConfigUnion{
        OfCloud: &anthropic.BetaCloudConfigParams{
            Networking: anthropic.BetaCloudConfigParamsNetworkingUnion{
                OfLimited: &anthropic.BetaLimitedNetworkParams{
                    AllowPackageManagers: anthropic.Bool(true),
                    AllowMCPServers:      anthropic.Bool(true),
                },
            },
        },
    },
})
```